**A workspace, a weekly paper agent and a personal benchmark**

A life scientist may be tired of describing the same research to Claude, may want a weekly report on newly published papers in the field, and may wonder whether a freshly released model handles their own work any better. One Claude Academy course produces a tool for each need: a workspace in which Claude knows the research already, an agent that reports every week on the papers it finds, and a benchmark of five tasks. Learners build all three in "AI Fluency for Scientists (beta)."